**Our finance person is asking how Claude API billing works: what we're charged for, which currency, whether we can be invoiced. What do I tell her?**

Charges for the Claude API are based on actual monthly usage, and every payment is in USD. Both credit card and invoicing options exist. Standard accounts can pay with major credit cards, while enterprise customers can arrange invoicing and other payment methods.

If she wants to see what has been consumed, usage tracking is in the Claude Console at https://platform.claude.com/. Payment methods are managed on the Console's Billing page, `platform.claude.com/spending/billing`.